# Annotated listing: a Python callback handler for Sign in with Claude

No SDK covers `auth.claude.com`, so this handler calls it with `httpx`. Signing in with Claude is a Beta Service whose endpoints, parameters and behavior can change.

After the user approves, the browser arrives at a URL like this:

```text
https://app.example.com/claude/callback?code=AUTH_CODE&iss=https%3A%2F%2Fidentity.anthropic.com%2Fusers&state=RANDOM_STATE
```

In the listing, `params` holds those query parameters and `stored` holds the values saved in this browser's session when the sign-in began. `AUTH` is `https://auth.claude.com`, `JWT_BEARER` is `urn:ietf:params:oauth:client-assertion-type:jwt-bearer`, `CLIENT_ID` and `REDIRECT_URI` are the app's own, and `client_assertion()` returns a short-lived JWT from your identity provider.

```python
def handle_callback(stored: dict, params: dict) -> str:
    if not secrets.compare_digest(
        params.get("state", "").encode(), stored["state"].encode()
    ):
        raise ValueError("state does not match")
    if params.get("iss") != "https://identity.anthropic.com/users":
        raise ValueError("iss does not match")
    if "error" in params:
        raise PermissionError(params["error"])
    code = params["code"]
    response = httpx.post(
        f"{AUTH}/v1/oauth/token",
        json={
            "grant_type": "authorization_code",
            "code": code,
            "code_verifier": stored["code_verifier"],
            "redirect_uri": REDIRECT_URI,
            "client_id": CLIENT_ID,
            "client_assertion_type": JWT_BEARER,
            "client_assertion": client_assertion(),
        },
    )
    response.raise_for_status()
    return response.json()["id_token"]
```

**The three guards.** They run in a fixed order: `state`, then `iss`, then `error`. The code is read only after all three pass.

**The POST.** It follows at once because the code works a single time and expires after 5 minutes. It goes from the back end to `https://auth.claude.com/v1/oauth/token`, so the ID token never travels through the browser. A public client omits the two assertion fields, and an app with a client secret sends `client_secret` in their place. Substituting this request for an authentication library's own token request might cause the library to skip security checks.

**The return value.** The response contains `access_token`, `token_type`, `expires_in`, `id_token` and `scope`. Sign-in uses `id_token`, a JWT of claims signed by Anthropic, and doesn't need `access_token`. The caller must validate that token before it reads any claim.